A pull request at a craft brewery's software shop adds tunnel configuration for a fermentation-log MCP server. The reviewer leaves a comment: the federation rule, organization and identity token are all there, but nothing names the service account. Is a variable missing?

The configuration is complete. In MCP tunnels on Claude Platform (research preview), the setup component's `setup init` command authenticates through Workload Identity Federation, and it derives the service account from the federation rule. For that reason it does not require `ANTHROPIC_SERVICE_ACCOUNT_ID` to be set separately.

What `setup init` does read is `ANTHROPIC_FEDERATION_RULE_ID`, `ANTHROPIC_ORGANIZATION_ID`, optionally `ANTHROPIC_WORKSPACE_ID`, and exactly one of `ANTHROPIC_IDENTITY_TOKEN_FILE` or `ANTHROPIC_IDENTITY_TOKEN`. The reviewer can check that the rule ID points at the intended federation rule, since that rule is where the service account comes from, and approve the change.